The Individual Contributor License Agreement (CLA) v2.2 of the Anthropic Terraform project describes itself as protection for more than one party. It says it is for the protection of the contributor as well as of Anthropic, PBC and Anthropic's users. The agreement also states that it does not change a contributor's rights to use their own contributions for any other purpose.